# Member names in `browser_toolset_20260801`

A toolset in the Claude beta Messages API groups several tools, called members. The members of the browser toolset are actions such as `scroll`, `key` and `mouse_move`. A member's name is used in two places: on the calls that invoke the action and in the configuration that adjusts it.

**On calls.** Every browser call is a `tool_use` block. It has `type: "tool_use"`, a string `id`, an `input` specific to the action, `toolset_name: "browser"` and an optional `caller` of type `BetaToolUseCaller`. The `name` field holds the member name. For example, a block with `name: "mouse_move"` carries a `BetaBrowserMouseMoveInput` and asks for the pointer to go to a viewport coordinate with no click.

**In configuration.** The object `BetaBrowserToolsetConfigs` is the per-member configuration for `browser_toolset_20260801`. It offers one optional field for each member tool. The key of that field is the member name, identical to the `name` on the member's `tool_use` blocks, so settings for the pointer-move action go under `mouse_move`.

Three rules govern the keys:

1. Any member of the toolset is an accepted key.
2. A member whose key is absent runs with its defaults.
3. A key that is not a member is rejected.

The reason for the third rule is that the fields of `BetaBrowserToolsetConfigs` are the complete member set of this toolset version. An unknown key therefore names nothing in `browser_toolset_20260801`. The first two rules together mean that a configuration can list just the members whose defaults need to change.